Hannah's startup has given up its only office and gone fully remote. She tries to clear out the single remaining address range on the company's approved list for the Claude API, and the request is refused with HTTP status 400.

The response carries this code from the beta IP Allowlist API:

```
error_code: "ip_allowlist_cannot_remove_last_range"
```

An IP allowlist is an organization's list of IP address ranges, and it cannot be empty while it is enforced. Hannah's list is enforced, so removing the final range is not accepted.

She has two ways forward. She can add a range, so that the list still has an entry once the old office's range is gone. Or she can turn enforcement off first and then empty the list. The second route takes a separate step, because Replace IP Allowlist (`POST /v1/organizations/ip_allowlist`) does not turn enforcement on or off.